Claude Opus 4.7 outperformed every Claude 4.6 family model on the OSWorld Verified benchmark at equivalent token usage and effort settings, according to Anthropic's testing reported on May 13, 2026 in "Best practices for computer and browser use with Claude." Effort is the level that controls how much the model thinks. Anthropic also found that Opus 4.7 on low effort scored similarly to Claude Sonnet 4.6 on max effort while using about one tenth of the tokens per task.